**Q: I manage our Semrush API usage. If I use the budget review skill from the Semrush plugin for Claude, it's going to fire off API calls to check things, isn't it?**

No. The skill in question is `semrush-api-budget-review`, part of the Semrush Skills - Automations.app plugin in the Claude marketplace, and its listing says it works "without executing requests." What it does is plan a review covering four things: Semrush API quota, entitlement, licensing, and read-only queries. The output is a plan for that review rather than a set of live queries against the Semrush API. API cost review is also one of the SEO workflow areas that the plugin's overall description names.